Suppose a verified organization processes one million input tokens and generates one million output tokens with Claude Mythos 5.2. At base rates the input costs $8 and the output costs $40, for $48 in total, so an output token is five times the price of an input token. The same token volume can be had for $24. The feature that cuts the bill in half is the Batch API, whose 50% discount on Claude Mythos 5.2 applies to both directions.